**Why re-sending a cut-off response gets rejected**

A Claude API agent loop hits its `max_tokens` limit, leaves the partial assistant turn at the end of `messages`, and sends the request again unchanged. On Claude 4.6 and later models, that request is refused. The reason is the position of the partial turn: with the truncated assistant content as the final message of a Messages API request, it counts as a prefill, which those models do not accept.